**Self-test: true or false about Claude Models on Google Cloud**

The statements below concern two offerings. Anthropic operates Claude Models on Google Cloud (Anthropic managed), and Google operates Claude Models on Google Cloud (Google managed) as part of its Agent Platform.

**1. Both offerings let you pick a regional endpoint.**
False. The Anthropic managed offering uses the location `global`. The choice among a global, multi-region or regional endpoint belongs to the Google managed offering.

**2. The two offerings turn on streaming in the same way.**
False. You stream on the Anthropic managed offering by putting `"stream": true` in the request body. On the Google managed offering you call a separate endpoint, `:streamRawPredict`.

**3. Every model ID on the Google managed offering contains `@`.**
False. The `@` form applies to models earlier than Claude 4.6, where it replaces the hyphen before the snapshot date, as in `claude-haiku-4-5@20251001`. The Anthropic managed offering writes the same model as `claude-haiku-4-5-20251001`, its Claude API ID. From Claude 4.6 on, both offerings use the Claude API ID.

**4. A feature's documentation page tells you which offerings support it.**
True. The **Availability** section of that page names each offering that supports the feature. Each offering also has its own documentation on feature support.

**5. A script that sends an API key to `api.anthropic.com` counts as the Anthropic managed offering.**
False. Such a script uses neither offering. Its calls can, however, be moved from the existing Anthropic organization to the Anthropic managed offering.